# Questions and answers: reading an MCP Client ID Metadata Document

The Model Context Protocol (MCP) authorization specification, version 2026-07-28, gives this example of a Client ID Metadata Document, the JSON file that describes a client whose identifier is an HTTPS URL:

```json
{
  "client_id": "https://app.example.com/oauth/client-metadata.json",
  "client_name": "Example MCP Client",
  "client_uri": "https://app.example.com",
  "logo_uri": "https://app.example.com/logo.png",
  "redirect_uris": [
    "http://127.0.0.1:3000/callback",
    "http://localhost:3000/callback"
  ],
  "application_type": "native",
  "grant_types": ["authorization_code"],
  "response_types": ["code"],
  "token_endpoint_auth_method": "none"
}
```

**When does a client need a document like this?**
It fits the most common scenario, in which client and server have no prior relationship. Where a relationship already exists, pre-registration is the mechanism to choose.

**Is support mandatory?**
Support is a SHOULD for MCP clients and for authorization servers. An MCP implementation that does support these documents MUST meet the requirements of the IETF draft "OAuth Client ID Metadata Document", draft-ietf-oauth-client-id-metadata-document-00.

**Where does the user encounter `client_name`?**
Once the authorization server has validated the document, it displays a consent page with that name. For this document, the user would see "Example MCP Client".

**What are the `redirect_uris` for?**
They form the list against which the request's `redirect_uri` is validated. After the user approves access, the authorization code reaches the client by way of that `redirect_uri`.

**Does `client_id` change at the token step?**
No. The client exchanges the code for an access token using the same URL, here `https://app.example.com/oauth/client-metadata.json`. It then sends its MCP requests to the MCP server with the access token and receives MCP responses.